Mid-appointment, a family doctor needs a summary of the chart while the patient sits across from her, and a long wait at the screen would stall the conversation. Elation Health's Clinical Insights, the summary feature in its primary care electronic health record, became faster at exactly this point. Anthropic's customer story reports that when Elation migrated the feature to Claude, the median time to start seeing insights dropped by 61%. With the previous model provider, the median time to first results had been 26 seconds. The interface also streams responses, so she can begin reading an answer as it generates. Together, the shorter wait and streaming connect the workflow more naturally to a live visit. Claude Haiku 4.5 is the model that exclusively powers Clinical Insights.